The `messages_changed` type separates appending from rewriting. Claude API cache diagnostics does not return it for new entries added to the end of `messages`. It returns it when model, system and tools all match but an earlier entry was altered, reordered or removed. Usual causes are truncated or edited history, and assistant turns or `tool_result` blocks re-serialized differently on resend. Treat history as append-only and echo assistant `content` and tool results verbatim, as in this Python line:

```python
messages.append({"role": "assistant", "content": response.content})
```